After a customer complaint about a bracket, a quality technician has to find and hold every suspect piece in the building. Knowing that the plant has some total on hand does not tell her which rack to walk to. That is why the claude-for-manufacturing plugin's consolidated dataset, the workbook emitted by `data-consolidate`, keeps an `inventory` tab with one row per part per location, joined on part and holding on-hand qty and location. The contract states that a single on-hand total on the `parts` tab is not a substitute for this tab. Its reason is short: "Containment needs the location." Containment is her task of rounding up the affected stock, so the tab to read is `inventory`, where each location of the bracket has its own row.